**No tool runner, so no client-side summaries**

Two ways of reaching the Claude API lack a tool runner: the Rust SDK and the CLI. Since client-side compaction is enabled on a tool runner call, its `compaction_control` parameter is unavailable in both. A Rust developer with a long conversation turns to server-side compaction at a token threshold. A CLI user likewise relies on server-side compaction, handled on Anthropic's servers without any integration on the SDK side.